**`task output swap refused`**

`task output swap refused (...)` is a Bash tool result in Claude Code that reports a failed check on a command's output file. Claude Code stores the output of every Bash command in a file under its temp directory. Each time it opens such a file, it confirms that the path still leads to the file it created, with no symbolic link, extra hard link, or moved directory redirecting it. When that confirmation fails, Claude Code declines to write or read output through the path and returns this message.